`excludedCommands` in the Python Agent SDK's `SandboxSettings` is a `list[str]` of commands that bypass sandbox restrictions, such as `["docker *"]`. The default is an empty list, `[]`. Commands covered by the list run unsandboxed automatically, without model involvement. That differs from `allowUnsandboxedCommands`, where the model requests an unsandboxed run and the request falls back to the permissions system.

```python
from claude_agent_sdk import ClaudeAgentOptions

options = ClaudeAgentOptions(
    sandbox={"enabled": True, "excludedCommands": ["docker *"]}
)
```